**Why long requests stop near 12.5 minutes**

A proxy in a Claude apps gateway deployment may log Claude Code requests that end after roughly 12.5 minutes. On gateways whose upstream is something other than `provider: anthropic`, that duration is how long Claude Code lets a stream run on nothing but pings when nobody has changed its idle setting. The setting is `CLAUDE_STREAM_IDLE_TIMEOUT_MS`, and its out-of-the-box value is `300000`. Thinking pauses that outlast this window call for a higher value in a gateway policy.